User management is the name of the sample set that applies to Claude Enterprise organizations for membership work: inviting people, and adding, changing or removing members. The Admin API serves both Claude Enterprise and Claude Console organizations, but its general member and invite examples are run with a Claude Console setup, in which `ANTHROPIC_AUTH_TOKEN` carries an access token and `ANTHROPIC_API_KEY` is unset. A Claude Enterprise organization uses the User management samples in their place.